**Catching a rejected setting before it spoils a full pass**

An eval runner can hide a configuration error by retrying or scoring zeros, then continue through every case and waste the round. A clear validation failure on a single case costs far less. So when a hill-climbing change to a Claude-powered app is a setting that the server validates at create or call time, such as `effort`, a tool config or a model parameter, one case goes first. It shows whether the setting is accepted, and echoed if the response reveals it. The `/claude-api hillclimb` loop calls this premise-probing config levers.